**Decision guide: will my cached prompt behave the same on another Claude model?**

Two properties of Claude API prompt caching vary by model and deserve a check before a switch: the minimum prefix length that can be cached, and the price of a cache read.

**Step 1. Find the target model's minimum.**

- 512 tokens: Claude Opus 5.6, Opus 5.5, Opus 5, Fable 5, Fable 5.1, Fable 5.2, Mythos 5, Mythos 5.1, Mythos 5.2, Sonnet 5.6, Sonnet 5.5 and Haiku 5.5. Confirm these in Anthropic's prompt caching docs before depending on them.
- 1024 tokens: Opus 4.8, Opus 4.1, Opus 4, Sonnet 5, Sonnet 4.6, Sonnet 4.5 and Sonnet 4.
- 2048 tokens: Opus 4.7, Mythos Preview and Haiku 3.5.
- 4096 tokens: Opus 4.6, Opus 4.5 and Haiku 4.5.

**Step 2. Do not infer the minimum from release order.** The figure does not fall steadily from one generation to the next. A prompt of 3K tokens is cached by Claude Opus 5, Opus 4.8 and Sonnet 4.6, while Opus 4.6 and Haiku 4.5 skip it without an error. Moving from Opus 4.8 to Opus 5 cuts the threshold from 1024 to 512, so a marked 700-token prefix begins creating cache entries with the caching code untouched.

**Step 3. Recompute savings with the target's read rate.** No single rate covers all models. Fable 5.2 and Mythos 5.2 read at 0.025× base input ($0.20/MTok), and Fable 5.1 and Mythos 5.1 at the same multiple ($0.25/MTok). Opus 5.6 and Opus 5.5 read at 0.05× ($0.20/MTok), as do Sonnet 5.6 and Sonnet 5.5 ($0.10/MTok). The remaining models read at roughly 0.1×.

A prefix above 4096 tokens clears every threshold listed, leaving only the read rate to check. A shorter prefix needs both checks.